**Q: Someone told me that anyone who uses Yoodli closes 23% more deals. Is that the claim?**

Not quite, because the figure has a condition attached. In Anthropic's case study on Yoodli, the AI sales roleplay platform built on Claude, the 23% increase in closed deals applies to sales reps who practice three or more roleplay scenarios per week. It isn't stated for every user regardless of how often they practice. The number is reported across Yoodli's customer organizations. The case study gives a second result at that same cross-customer level: new sales hires ramp 40% faster. It credits these results to the combination of realistic AI conversations and consistent, structured feedback.